**Anthropic PHP SDK: where do I plug in my own HTTP client for streaming?**

Pass it as the `streamingTransporter` request option when you construct the `Client`. It has to be a streaming-capable PSR-18 client, meaning one that implements PHP's standard HTTP client interface and returns the response body incrementally. With Guzzle, you create the instance with `'stream' => true`:

```php
use Anthropic\RequestOptions;
use GuzzleHttp\Client as GuzzleClient;

$myStreamingClient = new GuzzleClient(['stream' => true]);
$client = new Client(
    requestOptions: RequestOptions::with(streamingTransporter: $myStreamingClient),
);
```

The `GuzzleClient` alias keeps Guzzle's class apart from the SDK's own `Client`. The option is wrapped in `RequestOptions::with(...)` and handed over through the `requestOptions` named parameter.